**Submissions** is the place in the developer portal (claude.ai/directory/manage) where an organization reopens a plugin it has already started submitting to Anthropic's directory. The directory allows an organization one submission for each combination of GitHub repository and folder. Someone who wants to keep working on an existing plugin submission therefore opens it from **Submissions** and doesn't create a second one for the same repository and folder.